**`BetaManagedAgentsAutoPolicy` in the typed SDKs**

`BetaManagedAgentsAutoPolicy` (`BetaManagedAgentsAutoPolicyParam` in Go) is the SDK type for the Claude Managed Agents `auto` permission policy, under which the server evaluates each tool call. Each typed SDK has a minimum version:

- Go 1.72.0+: `OfAuto: &anthropic.BetaManagedAgentsAutoPolicyParam{}` in the `PermissionPolicy` union
- Java 2.63.0+: `.permissionPolicy(BetaManagedAgentsAutoPolicy.builder().build())`
- PHP 0.48.0+: `permissionPolicy: BetaManagedAgentsAutoPolicy::with()`
- C# 12.48.0+: `PermissionPolicy = new BetaManagedAgentsAutoPolicy()`

On an older release, upgrade the SDK or build the request via cURL or `ant`.